**Q: The Alabama Medicaid manuals page has a click-through screen. Does that block scripted downloads?**

It applies to the index page, and the chapter files remain directly reachable. The `STATES.md` scrape checklist in the fraud-detection skill of Anthropic's anthropics/healthcare repository notes that the Alabama index, https://medicaid.alabama.gov/content/Gated/7.6.1G_Provider_Manuals.aspx, has a CPT/CDT click-through, while the chapter PDFs return 200 when fetched directly with curl. Alabama publishes its provider manual quarterly as per-chapter PDFs, and the edition recorded in the checklist is April 2026. The row is marked done with 16 PDFs. It also notes that the manual has no ambulance/NET billing chapter, so Admin Code 560-X-18 was used in its place.